**Q: Where does /hiring-review get our company's settings?**

The hiring-review skill, part of the employment-legal plugin in Anthropic's claude-for-legal repository, tells Claude to load this configuration file:

```
~/.claude/plugins/config/claude-for-legal/employment-legal/CLAUDE.md
```

Claude takes four things from it: the jurisdictional footprint (the states and countries where the company has employees), the hiring review triggers, the restrictive covenant policy, and the location of the offer letter template.

The same file also controls the top of the finished review. The skill tells Claude to prepend the work-product header found in the file's `## Outputs` section. That header differs by user role, and the skill points to the `## Who's using this` section for the role.